An agent in the `code-quality` example plugin states its role in a frontmatter `description` and lists what it can do under `capabilities`:

```markdown
---
description: Expert code reviewer specializing in identifying bugs, security issues, and improvement opportunities
capabilities:
  - Analyze code for potential bugs and logic errors
  - Identify security vulnerabilities
  - Suggest performance improvements
  - Ensure code follows project standards
  - Review test coverage adequacy
---
```

The Markdown body then covers expertise, process and integration with skills. The plugin-structure skill of plugin-dev, in anthropics/claude-plugins-official, uses this layout for both `agents/code-reviewer.md`, quoted here, and `agents/test-generator.md`.